**Setup script (Claude Code cloud environments)**

A setup script is a Bash script attached to a Claude Code cloud environment. It runs when a new cloud session starts, before Claude Code launches. Its job is to install dependencies, configure tools, or fetch anything the session needs that isn't pre-installed. Because the script runs as root on Ubuntu 24.04, `apt install` works, and so do most language package managers.